A platform engineer at a retailer connects her agent dashboard to a Model Context Protocol (MCP) server that hosts a large catalog of packaged workflows. The dashboard shows only some of them, although the server team says more are listed.

One thing to check is paging. In the MCP Skills extension (`io.modelcontextprotocol/skills`), the `skills/list` operation, which discovers a server's skills, supports both pagination and caching. When a response includes `nextCursor`, the client passes that value as `params.cursor` to retrieve the next page:

```json
{
  "jsonrpc": "2.0",
  "id": 2,
  "method": "skills/list",
  "params": {
    "cursor": "<nextCursor value from the previous response>"
  }
}
```

The example uses protocol revision `2026-07-28` or later and omits `_meta`, the request metadata that every request MUST include. Her dashboard repeats the request while responses carry `nextCursor`. For caching, each result includes `ttlMs` and `cacheScope`, which describe freshness and sharing.